Claude's browser use and computer use toolsets are enabled on Amazon Bedrock (`bedrock-runtime`) by adding an entry to the `tools` array of an InvokeModel request. The entry's type is `browser_toolset_20260801` for browser use and `computer_toolset_20260801` for computer use. Only select models support them, and the two toolsets share the same list of models.